Since breakfast, Kofi has been migrating a web shop's templates in a single Claude Code conversation. By mid-afternoon the answers are worse than they were at the start, though no error has shown up.

Context pressure is one of the first things to check. The context window holds the conversation, and running `/context` in Claude Code shows how full it is.

If the window is near capacity, Kofi has two options. He can run `/compact` at a natural breakpoint, for instance right after finishing the checkout templates and before starting the account pages. Or he can run `/clear` to start fresh. If `/context` shows plenty of room, the window isn't the likely culprit, and he can check the active model with `/model` and the reasoning level with `/effort`.